Seeing a tool call happen twice is a known consequence of replacing the database with a backup in self-hosted Claude Managed Agents. An operator who plans a restore should expect that some agent actions performed through tools may be repeated once the deployment is back up. The cause is the handling of unfinished turns: a database restore makes those turns run again, tool calls included.